**Q: Our analysts don't want to learn another query language. Am I right that with Reco connected to Claude they can just ask in ordinary English?**

Yes, that matches how Reco's listing in the Claude marketplace describes it. Reco's MCP server, the component that links Claude to your Reco tenant, lets you query security data in plain language. The data is live, because Claude is connected directly to the tenant. The listing names five kinds of data as examples: threat alerts, posture issues, identities, OAuth grants and discovered agents. An analyst could ask Claude which threat alerts exist, or which agents Reco has discovered, in an everyday sentence. What comes back is limited to what the connected credential is already authorized to see.